# Questions about the session token in self-hosted runner hooks

These answers cover lifecycle hooks, the scripts a runner executes around each session in a Claude Code self-hosted environment (public beta on Team and Enterprise plans).

**Which hooks get the session token?**
Both `checkout`, which replaces the built-in clone and fetch, and `post-session`, which runs after the Claude Code process exits, receive it as `CLAUDE_CODE_SESSION_ACCESS_TOKEN`. It serves session-scoped API calls.

**Can `checkout` read its claims with `decode-token`?**
Not with the wrapper-script pattern. The command below depends on `CLAUDE_RUNNER_CLAUDE_BIN`, which the runner sets for wrapper scripts but not for the `checkout` hook:

```bash
"$CLAUDE_RUNNER_CLAUDE_BIN" self-hosted-runner decode-token
```

**How does `checkout` turn the token into git access, then?**
Verification uses a standard JWT library and the JWKS endpoint under `CLAUDE_RUNNER_API_BASE_URL`. After that, your own credential service issues a short-lived clone credential for the identity named in the `act` claim.

**Should the credential service look people up by email?**
No. The key is `act.sub`, and `act.email` should not be required, since the token carries an email only when the surface that created the session recorded one.

**What changes behind a self-hosted Agent Proxy?**
The runner has to register directly before `checkout` can verify the token. The same condition applies to `post-session` for three actions: verifying the token, exchanging it, and sending it to the Anthropic API directly.

**Can `post-session` tell which client created the session?**
On Claude Code v2.1.229 or later, `CLAUDE_RUNNER_CLIENT_PLATFORM` names the surface, for example `ios`, `desktop_app`, or `web_claude_ai`. Sessions without a recorded or recognized surface leave it unset, so a script running under `set -u` uses `"${CLAUDE_RUNNER_CLIENT_PLATFORM:-}"`.